A tutoring marketplace's PHP wrapper layers per-teacher overrides on top of each Claude call, and its author assumed they would merge with the normal arguments. In testing, nested settings vanished, and an overridden login header was ignored.

Both results follow the Anthropic PHP SDK's rules for the extra values set through `RequestOptions::with()`. When a key in `extraBodyParams` matches a documented parameter, the extra value replaces the whole parameter, nested values included. Nothing is merged, so an override such as `extraBodyParams: ['messages' => ...]` has to contain the complete value.

A name in `extraHeaders` likewise replaces the matching header, even one that the SDK sets by default. Some headers are exceptions. For example, when the client gets its token from a CLI sign-in or from Workload Identity Federation, the SDK sets `Authorization` itself, which explains the ignored header in the wrapper's test.